**Q: My machine has had Rust 1.80 on it for a while. That should be fine for writing an MCP server with `rmcp`, right?**

No, 1.80 is too old. The `rmcp` crate, which is the Rust SDK for the Model Context Protocol (MCP), declares 1.88 as its minimum Rust version, so you need Rust 1.88 or higher installed. The only other system requirement the MCP weather tutorial lists for Rust is Cargo, and Cargo is included when you install Rust, so it needs no separate setup.

You can see which versions you have by running these two commands:

```bash
rustc --version
cargo --version
```

If `rustc` reports anything below 1.88, move to a newer Rust release before adding `rmcp` to your project.